Code that expects a server tool's result to sit right after its call breaks on Claude API turns that mix server tools (run by Anthropic) with client tools (run by your code). In such a turn the call and the result are split across two responses, and the later one contains the result with no second copy of the `server_tool_use` block. Pairing therefore works by identifier: take the `id` of the `server_tool_use` block and find the result block with the same value in `tool_use_id`.